Jonas, a site reliability engineer at an online bookshop, is building a dashboard with one column per tool setting for every agent his team runs, and he needs to know how many columns to create and what to call them. His data comes from the `anthropic_beta_agents` data source of the Anthropic Terraform provider (public beta, so the schema may see breaking changes).

Under each agent's `tools` list, `items.tools.agent_toolset_20260401.configs` is a list of tool configurations. Every entry has eight read-only nested attributes, one per tool: `bash`, `edit`, `glob`, `grep`, `read`, `web_fetch`, `web_search` and `write`. Jonas makes eight columns with exactly those names, noting the underscores in `web_fetch` and `web_search`.

```text
items.tools.agent_toolset_20260401.configs.web_fetch
items.tools.agent_toolset_20260401.configs.web_search
```

These eight belong to `agent_toolset_20260401` only. A tools entry also has the separate attributes `custom` and `mcp_toolset`.